**Q: A few of us want to propose an MCP working group, and we keep hearing that we need a sponsor. Where do we even ask?**

Ask on the Model Context Protocol (MCP) Discord server, at discord.gg/modelcontextprotocol. You have two places to choose from: the channel closest to your topic, or `#wg-ig-group-creation`. If your idea is about transports, for example, the Transports working group's channel may be the closest one. Sponsorship has to cover both the proposed working group and its Leads, the people who provide operational leadership by setting agendas, facilitating and escalating. Get it before you submit the charter, because in the MCP process the proposers submit a charter once the group is sponsored.